In the standalone Claude Science app, Yuki's analyses were checked automatically. Since moving to Claude, those checks have stopped.

The feature is auto-review, which has the Reviewer check Claude's work. In Claude it is off until she turns it on, even if it was on in the app. On Team and Enterprise, the admin needs to allow it first. Before enabling it, she should know that it draws down usage faster, and that it runs when Claude finishes an analysis, not partway through. If it doesn't run in a chat she added from the app, she should start a new chat. If she would sooner conserve usage, she can leave auto-review off and run the Reviewer on demand for the analyses that matter.